The consolidation rule of the invoice-chase skill, in Anthropic's Small Business plugin, applies when a customer has multiple overdue invoices. The skill combines them into one email, lists each invoice with its number, amount and due date, and then states the combined total. The tone comes from the customer's score, the label based on that customer's payment history, and not from the score of the most overdue invoice.